An Owner at a video streaming company is preparing the credential that lets a Linux server link the content-metadata MCP server to claude.ai. He assumes he can look it up again next week, and that it is fairly harmless to share.

Both assumptions are wrong for the connect token of an MCP tunnel in Claude Enterprise. The token is shown once. Any tunnel client that connects with it can receive any request for the tunnel.

To create one, he opens the tunnel's page, finds **Connect tokens**, and clicks **Create connect token**. He enters a name and selects a lifetime under **Expires in**. He copies the token immediately and records when it expires, so that the team can track expiry dates. The token then goes to the engineer through the organization's secrets manager.